A conference-app vendor creates one workspace, a separate division of its Claude Platform organization, for each event that it serves. One morning the provisioning step fails with a `400` error and the message `Workspace limit reached`. The on-call engineer wonders whether finished events are using up room.

Each organization can have up to 1,000 workspaces by default, and creating one at the limit returns exactly that error. Two kinds are excluded from the count: the default workspace that every organization has, and archived workspaces.

Workspaces for finished events therefore still count until they are archived. Archiving them takes them out of the total and leaves room for new events. If the vendor expects to need more than 1,000 at once, the route to a higher number is to contact its account team.